**Migrating to the Claude Agent SDK: no work needed for filesystem settings**

Teams moving from the Claude Code SDK to its renamed successor, the Claude Agent SDK, can leave the loading of filesystem settings alone, since this part of the migration requires no action. For a short time, version v0.1.0 switched the default so that nothing was loaded from the filesystem, but the switch was later undone. The option whose default went through that brief change and reversal is `settingSources`.